Claude Tag lists the models currently available to you when you ask in the Slack thread in plain language, the same way you hand it any other task:

```text
@Claude what models can I use here?
```

The answer reflects the models Anthropic offers, narrowed by your organization's settings. Claude Tag is part of Team and Enterprise plans; it isn't available on Free, Pro, Max, or Ultra plans or for third-party deployments.